Prebuilt workers for Claude Managed Agents self-hosted sandboxes (beta) ship with the `ant` CLI and the Python, TypeScript, and Go SDKs, but one platform has you build the worker yourself instead. There, the process that serves the session queue is code you author, calling the Environments Work endpoints. That platform is Claude Models on Google Cloud (Anthropic managed).